Results of a sweep for AI policy drift are organized under five headings: REQUIRED updates, ADVISABLE updates, No action needed, Use case registry sync and Next steps. Use case registry sync suggests entries for approved use cases that the registry does not yet contain. Above the headings sit the date, the number of files scanned, the number new since the last sweep, and separate counts of REQUIRED and ADVISABLE gaps. This layout is the "AI Policy Monitor — Sweep Report" template of the policy-monitor skill in the ai-governance-legal plugin (anthropics/claude-for-legal).